Seeing an account email rather than the computer's login name after signing in to a gateway dates from 2026-08-25 on third-party (3P) deployments of Claude Desktop. It requires that the gateway return an email for the signed-in account. The behavior belongs to gateway device-code sign-in and was introduced in v1.37937.0.